**Q: Layout options for several participants, Zoom Video SDK on Windows?**

Four strategies are listed in the video-sdk/windows skill of the partner-built Zoom plugin, which lives in `anthropics/knowledge-work-plugins`:

- a grid layout, such as 2x2 or 3x3
- a gallery view that scrolls
- a large view of the active speaker with thumbnails
- picture-in-picture

The same skill also states that multi-user video in the Zoom Video SDK for Windows needs one HWND (Windows window handle) per user, with each user's video canvas subscribed to that user's own window or panel through `subscribeWithView`.